Some authorization servers require an account identifier such as `acme-prod` when a Claude Managed Agents agent calls their MCP server under its own identity, most often when the customer has more than one account there. In workload authorization grants, a Claude API beta available by request, the `wag` credential carries that identifier in an optional field named `aud_tenant`. A credential created without it shows `"aud_tenant": null` in the response.